# Case study: three C# services, three async tools failures

A company runs three services that create Claude Managed Agents sessions (beta, header `managed-agents-2026-04-01`) with the C# SDK. Each sets `AsyncTools`, the name that the C# and Go SDKs give the `async_tools` field. The Java and PHP SDKs call it `asyncTools`.

**Service A** began getting a 400 at creation with the text `is not available for this session`. That text means Anthropic doesn't offer async tools to the caller or for that configuration, or no longer does. The team's first worry was its older sessions, but existing sessions keep async tools when Anthropic stops offering them for new ones. The team omitted `AsyncTools` for new work and contacted support.

**Service B** got a 400 reading `does not support async tools`, naming a model that its main agent doesn't use. An engineer suspected the advisor, whose model the API doesn't check. The model belonged to a predefined agent on the main agent's list, rarely needed and never started in these sessions. The API checks every listed predefined agent, along with the agent's own model after configuration overrides. Switching that predefined agent to a supported model was the fix.

**Service C** created its session without trouble. Later, the stream reported `model_request_failed_error` because the Messages API refused async tools for the thread's model. The team interrupted the agent to end its open scripts and created a new session with a supported model. Had the refusal applied to the organization, the new session would have needed to go without async tools.